**I assumed subagents meant adopting the Agent SDK. Can I run them in parallel with just the Claude Messages API in Python?**

Yes. The Agent SDK and Claude Managed Agents have their own subagent support, but on the Messages API a subagent is simply another request with its own `messages` array and a short system prompt such as "You are a claims assistant." Send the requests side by side, join their answers, and give them to the orchestrator (the main agent) in one user turn so it can make the final decision. Below, `subagent(question)` sends one request and returns its seconds and answer, and `CLAIM` is the record text:

```python
from concurrent.futures import ThreadPoolExecutor

with ThreadPoolExecutor(max_workers=len(QUESTIONS)) as pool:
    found = list(pool.map(subagent, QUESTIONS))
findings = "\n".join(f"{q}\n{answer}" for q, (_, answer) in zip(QUESTIONS, found, strict=True))
messages = [{"role": "user", "content": f"{CLAIM}\n\nSubagents' findings:\n{findings}"}]
```